The spec review in the Design stage of Anthropic's AI-native SDLC playbook belongs to the product owner. The owner checks whether `spec.md`, the requirements and design spec written by Claude, solves the stated problem, and whether the open questions from the `intent.md` proto-spec are answered or carried forward. Each flagged concern is resolved with its policy owner before engineering sees the spec. The `spec.md` is then committed alongside `intent.md`, so the two files record what was asked for and what was decided.